`SetBold(start, end)`, `SetItalic(start, end)`, `SetUnderline(start, end)` and `SetStrikethrough(start, end)` are the basic text-style methods of `IChatMsgInfoBuilder`, the object that assembles chat messages in the Zoom Windows Meeting SDK. Each takes a start and an end position and applies its style (bold, italic, underline or strikethrough) over that range of the message text. The partner-built Zoom plugin in Anthropic's knowledge-work-plugins repository lists them in its Windows chat example.

```cpp
builder->SetContent(L"Check out this website for more info");
builder->SetBold(10, 22);  // bold on "this website"
```